The README for lua-lsp, Anthropic's Lua language server plugin for Claude Code, gives Homebrew as the way to install the Lua language server on macOS. The instruction appears under the heading "Via Homebrew (macOS)" and consists of one command, which installs the package named `lua-language-server`:

```bash
brew install lua-language-server
```

The plugin itself is in the GitHub repository anthropics/claude-plugins-official.